A museum's web developer has hundreds of exhibit captions and wants visitors to find related objects even when the captions share no words. He needs each caption as a vector, and he needs to know how long that vector is. These vectors are embeddings, and since Anthropic offers no embedding model, he uses Voyage AI by MongoDB through the `voyageai` Python package.

The client's `embed()` function accepts a list of strings:

```python
import voyageai

vo = voyageai.Client()

texts = ["Bronze helmet with cheek guards", "Painted clay drinking cup"]

result = vo.embed(texts, model="voyage-4", input_type="document")
print(result.embeddings[0])
print(result.embeddings[1])
```

`result.embeddings` is a list holding one vector per input text, so two captions produce two vectors. With `voyage-4` at its default dimension, each vector contains 1024 floating-point numbers. Setting `input_type="document"` marks the captions as stored material to be retrieved.